Order and fidelity both matter when a Python agent sends tool output back to the Claude API with thinking enabled. Claude's previous response enters the history first, exactly as received, and the tool result comes after it. Anthropic's inventory agent tutorial handles the first step by reusing the object the SDK returned and copying nothing out of it:

```python
# Send the response back whole, thinking blocks included
messages.append({"role": "assistant", "content": response.content})
```

A loop that alters the thinking blocks, or constructs new ones from their parts, gets a 400 error from the API.